**Q: A server I index from the MCP Registry has mixed formats, `1.0.0` and `2025-06-18`. There's no common scheme, so I assume my aggregator falls back to publish time?**

Publish time isn't the recommended fallback for a mixed pair; timestamps apply when neither version is semantic. With one valid semantic version and one non-semantic string, an MCP Registry aggregator SHOULD treat the semantic version as later, which favors `1.0.0` here. Look at the "latest" mark too, because the rule that a version marked "latest" is treated as later is listed ahead of this one. The registry always marks a version "latest" at publication when it can't parse the string as a semantic version, so `2025-06-18` may hold the mark. The MCP Registry is currently in preview.